**Q: With openshell-policy in claude-quickstarts, deleting a rule from `policy.yaml` should be enough on its own, right? `revoked.txt` looks redundant.**

It isn't redundant. The agentpolicy ledger keeps every grant ever approved, and promote, the step that turns what sessions used into a diff of `policy.yaml`, would offer the deleted rule again on its next run. Once the destination's `host:port` is a line in the profile's `revoked.txt`, promote skips every grant that reaches it, however the rule is named or spelled. An agent's proposal for that destination also waits for a person instead of being approved. To give the destination back later, delete its line from `revoked.txt`.